# Brand voice rules and channel memory in Claude Tag

Claude Tag, which puts Claude in Slack as `@Claude`, has a channel memory: entries saved for a channel that apply to everyone's threads there, not only to the thread of the person who saved them. Marketing teams use it for brand voice, meaning the tone and terminology that their copy should follow. Claude follows the tone and terminology rules in a channel's memory, so a rule needs to be stated only once to govern every later draft in that channel.

A rule is saved with a message built on the phrase "remember for this channel":

```text
@Claude remember for this channel: headlines use sentence case, "sign up" is the verb and "signup" is the noun, and the product is never called a platform.
```

This one message carries three rules: a capitalization convention for headlines, a distinction between a verb and a noun, and a word that must not be used for the product. When a teammate later asks Claude in the same channel to turn a thread into an announcement draft, the request doesn't have to repeat any of them. Saving brand voice rules requires no connection to an outside tool, because it works on Slack content alone.

The example is also a model of length. Entries should stay short, since long ones crowd out everything else that the channel has saved, such as a standing role for handling requests or a policy answer.

Saved rules are open to inspection and can be corrected. To check them, ask:

```text
@Claude what do you remember about this channel?
```

If the team's terminology has changed since an entry was saved, tell Claude to update that entry.